The default of `inference.thinking_binding` (`CMA_INFERENCE__THINKING_BINDING`) depends on the provider of a self-hosted Claude Managed Agents server: it is `true`, except with `gateway`, where it is `false`. The setting exists for `anthropic`, `bedrock`, and `gateway` with `format: anthropic-messages`. When on, the server sends the `thinking.block_binding` field and the `thinking-binding-controls-2026-08-01` beta, the means by which a model's earlier thinking goes back with each call and its reasoning is kept. If the setting is off or not available, models that omit thinking text by default lose their earlier reasoning, and no error reports it.